**Q: What actually belongs in CLAUDE.md?**

Put always-on instructions there. Claude Code loads the CLAUDE.md file into every conversation, so it suits guidance that should hold no matter what the task is. Three kinds of content fit well:

- Project-wide standards that always apply
- Constraints such as "never modify the database schema"
- Framework preferences and coding style

A rule like the schema constraint has to be in front of Claude at all times, and CLAUDE.md provides that. A skill, by contrast, loads only when Claude matches a request to it, which makes skills the better home for knowledge that is relevant only sometimes.